The `fallbacks` parameter on Claude Platform is for handling classifier refusals. When a request is refused by a classifier, `fallbacks` provides a way to retry that request on another Claude model. Anthropic points developers working with Claude Fable 5 (`claude-fable-5` on the Claude API) to this parameter, under the topic of refusals and fallback.